A hobbyist is starting an app to track his running club's races. He needs to set up a new project, define the data records, add some server-side logic and include an AI helper, and he is unsure which tool on Base44 handles all that setup.

The Base44 plugin for Claude includes a skill for this, base44-cli, which covers the base44 CLI, Base44's command-line tool. According to the plugin's listing, "The base44 CLI is used for EVERYTHING related to base44 projects." The listing spells out what that includes: resource configuration for entities, backend functions, realtime actors and AI agents; project initialization; and actions such as resource creation. For the runner, initializing the project, configuring the entities for races and setting up a backend function and an AI agent all fall under the CLI that base44-cli describes.